A regulatory affairs lead at a small device company has a trial protocol drafted through the description of the intervention. It still has nothing on measuring results, reporting harms or analyzing the data, and she wants to know what fills that gap.

In Anthropic's life-sciences repository on GitHub, the clinical-trial-protocol skill covers this in Step 4, a subskill titled "Clinical Protocol Operations and Statistics" and kept in `references/04-protocol-operations.md`. Step 4 generates Sections 8-11 of a clinical study protocol. Those sections add efficacy and safety assessments, adverse event reporting, a statistical analysis plan with sample size calculation, regulatory/operational considerations, and references, which complete the protocol.

She installs the skill in Claude Code with these commands:

```bash
/plugin marketplace add anthropics/life-sciences
/plugin install clinical-trial-protocol@life-sciences
```